To simplify its cloud footprint, a plumbing-supply wholesaler plans to disconnect the bucket behind its parts-lookup assistant on the Claude API. The migration note says, "Everything else about the workspace stays the same."

That line needs correcting. The workspace is on Enterprise Frontier Safeguards (EFS), a beta offering of Zero Data Retention for eligible organizations, in which Sealed Safety Data is written to storage the customer owns. Customer-owned storage is a requirement of EFS, so a workspace that stops using it leaves EFS. A workspace on Anthropic-managed storage isn't on EFS, because Anthropic stores encrypted copies of its prompts and responses. If the wholesaler wants the assistant to remain on EFS, the workspace has to keep a customer-owned bucket. If leaving is intended, the note should say so, and the shutdown steps should be done in Anthropic's stated order.